Maya, a recent graduate, has an interview for an entry-level sales job and wants to know where the role fits and whether AI is changing it. The role is business development rep, or BDR. John Albert, a BDR at Anthropic, described it in an August 7, 2026 article on claude.com: BDRs sit at the beginning of the sales process, where they qualify inbound demand and build outbound pipeline for the business. Inbound means prospects who reach out with interest; outbound means accounts the rep researches and approaches. Albert wrote that at Anthropic, both motions "now run through Claude first." In practice, he explained, replies to customers arrive as drafts he reviews before sending, and his outbound work starts from research he did not have to spend hours compiling.